**One request, a digest every week**

Nobody has to ask again each week for a summary of the channel's threads and the tickets and pull requests linked in them. A single message, sent one time in the team's channel, starts the recurring post, and Claude publishes a new digest weekly from then on. This recurring job is a routine in Claude Tag, the product that puts Claude in a channel as @Claude. The weekly status use also needs the team's tracker connected.